In an interior design assistant, the expert guidance stored in the chat history sometimes shows up as readable text and sometimes as an encrypted string. The developer avoids reusing any prompt prefix that contains it, suspecting the encrypted form would spoil the savings.

No such precaution is needed. The advisor tool on the Claude Messages API (beta, header `advisor-tool-2026-03-01`) has two independent prompt caching layers: one for the executor model doing the task and one for the advisor model it consults.

On the executor side, the `advisor_tool_result` block is cacheable like any other content block. A `cache_control` breakpoint placed after it in a later request hits. The executor's prompt always holds the plaintext advice, so caching works identically whether the client received `text` or `encrypted_content`.

The advisor-side layer is separate and is enabled through `caching` on the tool definition.